More relevant responses, and the ability to work directly inside a user's tools, are the two benefits Anthropic claimed in July 2025 for giving Claude the same tools, data, and context that its user has. Anthropic described the shift as a move from helpful assistant to informed AI collaborator. The means of providing that shared access are connectors, which Anthropic presented when it launched the Claude connectors directory on July 14, 2025.